Priya maintains dashboards for a logistics firm, and she found a small fix she wants to send to an open repository of chat-agent plugins. A colleague told her she would first have to sign something. She wants to know why and with whom.

The repository is claude-tag-plugins on GitHub, and the document is its Individual Contributor License Agreement (CLA), version 2.2. A CLA is the agreement that sets the terms on which a contributor's work is licensed. This one states that the project is owned and managed by Anthropic, PBC, which it calls the "Company". Anthropic must have a signed CLA on file from each Contributor. The stated reason is to clarify the intellectual property license granted with Contributions from any person or entity. Priya's signature indicates her agreement with the license terms.